**Q: Why does the Chat SDK × Managed Agents quickstart say never to trust a conversation ID? It's just an identifier the page got from my own server.**

In this quickstart the conversation ID is a Managed Agents session ID, and it arrives from the browser on later requests. The server then uses that value as an API path parameter when it calls the Managed Agents API.

The risk comes from the reach of the server's Anthropic credentials: they can see every session in the workspace, including sessions that belong to other agents. An unchecked ID from a client could therefore point at a session that has nothing to do with this app. The quickstart guards against this with `ownedSession()` in `src/managed-agents.ts`, which every session-touching route goes through.